A freelance developer already works in Claude Code, Anthropic's agentic coding tool, and has been hired to build a client's first hosted agent. He wants current guidance and a guided setup without leaving his coding tool.

Claude Code provides the `/claude-api` skill by default. It gives Claude detailed, up-to-date reference material for building applications on Claude Managed Agents, Anthropic's suite of APIs for building and deploying production-grade agents. Anthropic highly recommends using the skill for best practices on setting up a Managed Agents application.

To begin, he runs:

```
/claude-api managed-agents-onboard
```

That command starts an interview-driven walkthrough for setting up a new Managed Agent from scratch.